A client-side loop, rather than Claude Platform's advisor tool, connected executor and advisor in the pairings that Anthropic ran on August 7, 2026. Under that arrangement, letting a low-effort Claude Sonnet 5 executor consult an advisor raised its score by 23 points over the same executor with no help. The work consisted of 113 original long-horizon engineering tasks spanning five languages, each checked by a program-based verifier. The benchmark is Datacurve's DeepSWE.